**Q: I'm new to this. Which part of the Windsor.ai for CRM & Pipeline plugin would Claude use to compare or rank how our CRM numbers are doing, and does it cover Zoho?**

The skill for that is `crm-insights`, one of the skills included in the Windsor.ai for CRM & Pipeline plugin for Claude. It reports, ranks, compares and trends CRM performance through Windsor.ai. Zoho CRM is covered, along with five other systems: HubSpot, Salesforce, Pipedrive, GoHighLevel and ActiveCampaign. Its description says to use it when a user asks about things such as contacts and companies. Making changes to CRM records is the job of a separate skill, `crm-manage`.